**Q: How does MagicSchool's founder rank its adoption compared with other AI tools?**

Adeel Khan, who founded the Claude-powered K-12 platform MagicSchool, makes large claims in Anthropic's case study. He says, "We're the fastest growing technology platform for schools ever." He also notes that, outside of coding assistant tools, MagicSchool may be "the most used domain-specific AI tool in the world." On professions, he suggests that "when you think about professions that have embraced AI, it probably goes: programmers, engineers, and then educators – which is remarkable and largely unreported." These are Khan's own claims, and the last two carry his hedges "may" and "probably."